Async code that fetches a raw HTTP response with the Anthropic Python SDK has to put `await` in front of `.json()`, `.text()`, `.read()`, and `.parse()`. On the async client, a `.with_raw_response` call hands back an `AsyncAPIResponse`. With the synchronous client the result is an `APIResponse`, and the underlying `httpx2.Response` is found in its `.http_response` attribute.

```python
import asyncio
from anthropic import AsyncAnthropic

client = AsyncAnthropic()


async def main() -> None:
    response = await client.messages.with_raw_response.create(
        max_tokens=1024,
        messages=[{"role": "user", "content": "Hello"}],
        model="claude-opus-5-6",
    )
    message = await response.parse()
    print(message.content)


asyncio.run(main())
```